Some Claude API requests run correctly as messages yet cannot be measured beforehand. That is the case when a request uses MCP servers through the MCP connector, or includes code execution, tool search, web fetch, web search or any other server tool apart from the advisor tool. The token figure for such a request comes after it runs, from the `usage` object in the Messages API response. Submitting it to the token counting endpoint (`messages/count_tokens`) instead yields an `invalid_request_error`.